Campaigns, campaign messages and message groups each have a matching create tool and delete tool for an AI assistant working in an Attentive account. For campaigns the pair is `create_campaign` and `delete_campaign`, for messages `create_campaign_message` and `delete_campaign_message`, and for groups `create_campaign_message_group` and `delete_campaign_message_group`. Alongside them sit `get_campaign`, `get_campaign_message_group` and `get_campaign_metrics`. All nine are among the tools of the Attentive MCP server, a plugin in the Claude marketplace.